**Monitoring scripts that avoid beta commands**

An observability engineer scripts where his team's Claude telemetry gets sent, using Anthropic's `ant` command-line tool. He would like to stop depending on beta commands for that job. A colleague who works with Amazon Bedrock also asks which release knows about callers that are IAM users or the root user.

Version 2.21.0 of the `ant` CLI, released on 2026-12-16, answers both. It added support for telemetry destinations outside beta, and it added IAM user and root user caller types for Amazon Bedrock.

One field deserves a check before he migrates. Version 2.19.0 (2026-12-10) had added `delivery_health.traces`, and that release note described it as an addition to beta telemetry destinations. If his dashboard reads `delivery_health.traces`, he should confirm that the field appears on the non-beta resource before switching that step over.